Late on a Friday, Henrik needs to cut a federation rule off from one workspace at his travel startup, and a shell is the only tool he has open. A single curl command against the Claude API's Remove Federation Rule Workspace endpoint does it:

```bash
curl https://api.anthropic.com/v1/organizations/federation_rules/$FEDERATION_RULE_ID/workspaces/$WORKSPACE_ID \
    -X DELETE \
    -H 'anthropic-version: 2026-10-21' \
    -H "Authorization: Bearer $ANTHROPIC_API_KEY"
```

He sets `FEDERATION_RULE_ID` to the rule's ID and `WORKSPACE_ID` to the workspace's ID. The variable name `ANTHROPIC_API_KEY` can mislead: the Bearer value has to be an OAuth access token with the `org:admin` scope, obtained from `ant auth login --scope org:admin` or a workload identity federation rule. An Admin API key placed there is not accepted. Such a token manages rules whose `oauth_scope` is `workspace:developer` or `workspace:inference`; other scopes may need a Console session.